**Q: Surely it's harmless to add a couple of spare seconds to each QuickDesign clip so the speech doesn't get cut off?**

The QuickDesign skill (quickdesign plugin, anthropics/claude-plugins-community) warns against padding just to "be safe". In its guidance for Seedance 2.0, it says the model fits the audio to the requested duration, so extra time becomes dead air or stretched mouth movement. Claude is told to add 1-2 seconds in only two cases. One is when a meaningful gesture or beat follows the speech, such as a turn to camera with a smile, which needs about 1 second. The other is when the closing segment needs visual breath to land the call to action (CTA), where 1 second lets a smile, wave or product hold register.